The GitHub half is finished for a community radio station's website: its Actions job can fetch a signed token describing each run. The volunteer developer now has to tell Anthropic to accept those tokens, so that the job can draft show notes with the Claude API, and doesn't know where to click.

This is the Anthropic side of Workload Identity Federation (WIF), and the Claude Console has a wizard for it:

1. Open the Workload identity page at `platform.claude.com/keys/workload-identity`.
2. Click **Connect workload**.
3. Select the **GitHub Actions** tile.

The wizard then guides the developer through three resources. It registers the issuer (GitHub's `https://token.actions.githubusercontent.com`), creates a service account, and creates a federation rule, which determines the workflow runs that can authenticate. The wizard isn't the only route: the same issuer and rule values can be sent to the Admin API.